The release report for a parcel-tracking chatbot on Claude Fable 5.1 has a line waiting to be filled in. Replayed production conversations showed almost no lost reasoning, but most were brief status questions with hardly any reasoning in them. The developer is tempted to write "passed."

That word would mislead. Preserved thinking on the Claude API only checks `thinking` blocks that a request replays, verifying each against the conversation that produced it. When production traffic genuinely carries little thinking, a low break count shows low exposure to the check. It does not show that the harness leaves earlier turns untouched.

The report should state plainly that the traffic holds little thinking and label this a finding about exposure. To test the harness itself, the developer makes a separate capture with reasoning-heavy tasks or raised `output_config.effort`.